**Q: Suppose I have four Claude model tiers and three effort levels to compare. What does a staircase walk save over testing them all?**

A full grid costs tiers × effort notches, so twelve cells in your case. A staircase walk, which follows the edge of the region clearing your quality floor, visits roughly tiers + notches, so about seven. The cells it skips are the expensive corner.

Whether that matters in dollars depends on your eval. One measured program's entire grid cost about $20 all-in. With an eval that cheap, the main thing the walk buys is discipline: a procedure you can pre-register before seeing results.